**Red or green on my dashboard for `scan_unavailable`?**

*My status page shows whether members can get each Claude Enterprise plugin. One served version has `status` `errored`, `reason` `scan_unavailable`. Which color?*

Neither; show it as undetermined. With content scanning on, this is the one `content_scan` state for which the Plugins API response does not reveal whether the scan withholds the plugin from members. Every other `errored` reason does withhold it.

A request to make a version in this state the served version also has no fixed outcome. It checks the scan again, and the result decides the response. You get `503` if the result is still unavailable, or `400 scan_failed` if the scan could not run. Don't use that request as a probe, because choosing a version pins the plugin permanently.